The Compliance API's local session endpoints became generally available for Claude for Microsoft 365 sessions, according to an entry in Anthropic's Claude changelog. Four Microsoft applications are covered by the release: Excel, PowerPoint, Word, and Outlook. With it, transcripts of sessions held with Claude in those applications are available through the Compliance API. The entry is titled "Compliance API transcripts of Microsoft 365 sessions are now generally available."